The Xero reconciliation reference (`xero-reconcile.md`) belongs to the month-end-prep skill in Anthropic's Small Business plugin. It tells Claude when to look up the organisation's base currency, country and financial year end: once, at the start of the close. The instruction has a condition attached. The lookup is needed only if the business context does not already carry those details. The tools for it are `get_organisation_info` (currency and country) and `get_organisation_financial_year` (year end).